# Exercises: will this token exchange succeed?

These exercises concern Workload Identity Federation on the Claude API. A workload sends a JWT (the assertion) to `POST /v1/oauth/token`, and Anthropic evaluates it against a federation rule. Assume the rule has `audience` set to `claude-prod`, `subject_prefix` set to `svc:billing:*`, and a `claims` map requiring `env` to be `prod`. Each token is correctly signed, in date, and from the registered issuer.

**1.** The payload is:

```json
{ "aud": ["metrics", "claude-prod"], "sub": "svc:billing:worker", "env": "prod" }
```

*Accepted.* An array `aud` passes when one element equals the rule's `audience` exactly. The trailing `*` makes the subject check a prefix match, and the top-level `env` claim agrees with the map.

**2.** The same token, with `"aud": "claude-prod-eu"`.

*Denied.* The audience must match exactly, and a longer string that begins with the right text does not qualify.

**3.** The first token, with `"sub": "svc:Billing:worker"`.

*Denied.* Subject comparison is case-sensitive.

**4.** The first token, after the rule's `subject_prefix` is edited to `svc:billing`.

*Denied.* With no trailing `*`, the value must equal `sub` in full.

**5.** The first token, with `env` moved inside a nested object.

*Denied.* Each key in the `claims` map is compared with the same-named top-level claim.

**6.** The first token also carries a `jti` claim. It was exchanged successfully, and the workload's refresh now rereads the same unrotated token from disk.

*Denied.* An assertion with a `jti` can be exchanged only once. The authentication history in the Claude Console labels the second attempt `jti_reused`, and a retry loop that resends one JWT gets the same result. The workload has to mint a fresh assertion for every exchange.